`client.beta().environments()` is the beta environments resource of the Anthropic Rust SDK. Four of its methods, `create`, `retrieve`, `update` and `archive`, return a `BetaEnvironment` when awaited. `list` returns `Page<BetaEnvironment>`, a page of environments, and `delete` returns `BetaEnvironmentDeleteResponse`. Each method takes its own params type and calls the endpoint shown here:

```text
create(EnvironmentCreateParams)      POST   /v1/environments
retrieve(EnvironmentRetrieveParams)  GET    /v1/environments/{environment_id}
update(EnvironmentUpdateParams)      POST   /v1/environments/{environment_id}
archive(EnvironmentArchiveParams)    POST   /v1/environments/{environment_id}/archive
list(EnvironmentListParams)          GET    /v1/environments
delete(EnvironmentDeleteParams)      DELETE /v1/environments/{environment_id}
```